Compaction on Claude Haiku 5.5 involves two separately priced parts when it runs on the Messages API: the summary of the conversation and the reply. Each part is priced by the size of its own prompt. Size matters on this model because prompts over 100,000 tokens are billed at long context prices, so the summary and the reply are each measured against that boundary separately.